**Q: How do I keep my React effect from joining a Zoom Video SDK session too early, or twice?**

Put a guard at the top. The join effect in the Zoom plugin's React example, from the anthropics/knowledge-work-plugins repository, begins with `if (!client || isJoined) return;`, so it exits when no client exists yet or when the join is already marked done. Otherwise it awaits `client.join(topic, signature, userName)`, stores the result of `client.getMediaStream()` in state, and sets `isJoined` to true.

```typescript
useEffect(() => {
  if (!client || isJoined) return;

  const join = async () => {
    await client.join(topic, signature, userName);
    const mediaStream = client.getMediaStream();
    setStream(mediaStream);
    setIsJoined(true);
  };
  join();
}, [client, topic, signature, userName, isJoined]);
```

The `isJoined` flag starts as `false` and turns true only after the join completes.